**`createBreakoutRoom` (Zoom Android Meeting SDK)**

`createBreakoutRoom` is the method on the Android creator helper that makes a given number of Zoom breakout rooms. In the Zoom plugin's breakout rooms reference, `creator` is the helper returned by `getCreatorHelper()`, and `creator?.createBreakoutRoom(5)` creates five rooms. The call returns an error code, which the app compares with `SDKError.SDKERR_SUCCESS`. A companion method, `createBreakoutRoomWithName`, creates a named room, as in `creator?.createBreakoutRoomWithName("Engineering")`.

```kotlin
val error = creator?.createBreakoutRoom(5)  // Create 5 rooms
if (error == SDKError.SDKERR_SUCCESS) {
    Log.d("Breakout", "Rooms created")
}
```